A failed webhook signature check tied to a GitHub Enterprise (GHE) configuration leaves an entry in Anthropic's Compliance API activity feed. The entry names the configuration through the string `ghe_configuration_id` and also carries an `actor`. When paging through `GET /v1/compliance/activities`, these failures can be recognized by the type `ghe_webhook_signature_invalid`, and their object name is `GheWebhookSignatureInvalid`.